Investigation Lead is an agent in the `employment-legal` plugin of Anthropic's Claude for Legal that opens, tracks, adds to and summarizes internal investigation matters. Policy Drafter, in the same plugin, drafts employment policies with state supplements where the law differs. Summaries and policies from these agents are drafts for attorney review. The first line below runs Investigation Lead and the second runs Policy Drafter.

```
/employment-legal:investigation-open
/employment-legal:policy-drafting
```